Prompt cache reads, the input tokens that Claude serves from an existing cache entry, are priced per model as a multiple of base input price. MTok means one million tokens.

| Models | Multiple | Price |
|---|---|---|
| Claude Fable 5.2, Claude Mythos 5.2 | 0.025× | $0.20/MTok |
| Claude Fable 5.1, Claude Mythos 5.1 | 0.025× | $0.25/MTok |
| Claude Opus 5.6, Claude Opus 5.5 | 0.05× | $0.20/MTok |
| Claude Sonnet 5.6, Claude Sonnet 5.5 | 0.05× | $0.10/MTok |

Models outside this table pay about 0.1×.